A developer building a math tutoring app on Claude Sonnet 5.6 was writing the code that handles a streaming Messages API call. He needed to decide which parts of the reply would come in gradually and which would come in whole, so that the screen could be laid out properly.

Anthropic's changelog entry of Dec 21, 2026 settles this for Claude Opus 5.6 and Claude Sonnet 5.6. The two kinds of output behave differently. A thinking summary, which is a summary of Claude's thinking, is delivered all at once, at the moment its thinking block finishes. Response text, the answer itself, still streams. For the tutoring app, the student sees the answer build up as it is streamed, while the area for the summary receives its content in one piece once that thinking block is done.